One final result, sent after the tool has finished, is how a call to a non-custom tool gets answered in the Claude Messages API. Async behavior, such as `status: "running"` or further results for the same call, isn't allowed for tools like the bash tool or the wait tool. If `messages` already hold such results, swap them for that single final one. The 400 error that signals the problem contains `only when the call's tool is a custom tool that the request defines`.